Adding a telemetry destination to an organization and enumerating the existing ones both go through the collection path /v1/organizations/telemetry_destinations. The HTTP verb decides the operation: POST creates a destination and produces a `BetaTelemetryDestination`, and GET lists destinations as a `BetaTelemetryDestinationsPageCursor`. With Anthropic's TypeScript SDK, the matching calls are `client.beta.organization.telemetryDestinations.create` and `client.beta.organization.telemetryDestinations.list`, which belong to the beta namespace.

```ts
// POST /v1/organizations/telemetry_destinations
client.beta.organization.telemetryDestinations.create({ ...params })
// GET /v1/organizations/telemetry_destinations
client.beta.organization.telemetryDestinations.list({ ...params })
```